A heating technician has just added his company's UpHome plugin to Claude. He has two questions: how the link to UpHome gets set up, and whether the plugin covers heating zones and meters or only buildings.

Both are addressed by the `control` skill, one of the three components of UpHome Control, a read-only plugin for UpHome customers in the European Union. The skill is a set of instructions with two subjects. The first is how to answer questions about UpHome projects, buildings, apartments, controllers, heating zones and meters with the UpHome Control connector. The second is how to connect that connector, which is the part of the plugin that connects to `ai.up.homes`.

Heating zones and meters are named in that list, so his questions about them fall within the skill's scope.